**Found `CMA_SANDBOX_WORKSPACE_KEEP` while reading through our Compose setup. What does it control?**

On a Docker Compose deployment of self-hosted Claude Managed Agents, that variable in `.env` sets the idle limit for a session's `/workspace` volume. The default is 7 days. The stack checks hourly and also at a restart.

It becomes important when you pause an agent, because idle time can go on counting during the pause. Once you unpause, the next check can delete any volume that is already past the limit, whether that check is the hourly one or comes from a restart. An administrator can avoid this by sending each idle or `paused` session an update session request with no changes, after the agent reaches `paused` and just before unpausing.